**Putting a hard ceiling on cost**

Raj, a build engineer, has a nightly job that runs Claude Code with `-p` while nobody is watching. To stay within his monthly allowance, he lowered the effort level and added "please keep this brief" to the prompt. His manager asks whether that caps the bill.

It doesn't. For how much Claude Code spends, the effort level and Claude's own pace are non-deterministic, which means Claude decides. A request in the prompt is likewise something Claude reads and weighs.

The deterministic controls, which Raj configures and which don't depend on the model's judgment, are these:

* `--max-turns`, used with `-p`
* `--max-budget-usd`, used with `-p`
* A spend limit he has set

Since his job already uses `-p`, Raj can add either flag to the run, or set a spend limit.